A database administrator named Tomasz is reviewing his team's Claude apps gateway deployment and asks whether a last copy of the PostgreSQL data is kept when the database goes away.

In the gateway's AWS Terraform module (`examples/gateway/aws/terraform` in anthropics/claude-code), the answer depends on one variable, `deletion_protection`. Besides blocking accidental deletion of RDS and the load balancer, that switch controls the RDS setting `skip_final_snapshot`. A protected instance, meaning one left at the default of `true`, therefore always leaves a final snapshot.

The reverse matters for trials. When Tomasz sets `deletion_protection = false` and runs `terraform apply`, RDS flips to `skip_final_snapshot`. That apply has to come before `terraform destroy`, because the provider checks the value held in Terraform state and not the value in the configuration.